`The gateway is limiting sign-in attempts right now` is the message Claude Code shows when a developer reaches the Claude apps gateway's `rate_limits.device_authorization` limit. `Too many attempts came from your network` appears on the gateway's verification page and corresponds to `rate_limits.device_verify`. Whichever limit is reached, the gateway logs a `sign-in refused` line that names the setting to change. All three messages appear from v2.1.274.